Best practices for AI adoption at investment and trading firms, together with an account of what Claude takes on for each team, are the subject of one Anthropic guide. The material comes from Anthropic's own work with buy-side firms, which the company says it draws from in outlining both topics. That guide is called "The AI investment firm".